`videoSdk.addListener(sessionListener)` registers the session listener in the Android join example of the Zoom plugin's Video SDK skill. The Zoom plugin is a partner-built Claude plugin in the anthropics/knowledge-work-plugins repository. The call sits between two others: it runs once `videoSdk.initialize(initParams)` has succeeded and its result has been checked, and it runs before `videoSdk.joinSession(...)`.

```kotlin
val initResult = videoSdk.initialize(initParams)
check(initResult.isSuccess) { "SDK init failed" }

videoSdk.addListener(sessionListener)

val joinResult = videoSdk.joinSession(
  sessionName = sessionName,
  userName = userName,
  token = token
)
```